**Where `ZOOM_API_KEY` and `ZOOM_API_SECRET` come from**

`ZOOM_API_KEY` and `ZOOM_API_SECRET` are the Build-platform credentials used by the scribe skill of the Zoom plugin, a partner-built plugin in Anthropic's knowledge-work-plugins GitHub repository. The first is the issuer key and the second is the signing secret for JWT authentication. The skill's environment-variable reference places these credentials in the Zoom developer portal, on the Build app credential page.